**Questions about segment figures in the S&P Global tear-sheet skill**

These answers cover the tear-sheet skill of the S&P Global plugin in the anthropics/financial-services GitHub repository, which directs Claude to produce a company profile as a Word document.

*Which segment metrics does the skill derive?*
It derives two: year-over-year (YoY) segment revenue growth, and segment mix, which is each segment's revenue as a % of consolidated total revenue.

*What else is calculated alongside them?*
The list includes Gross, EBITDA, FCF (free cash flow) and Operating Margin %, YoY revenue and EPS growth, FCF Conversion (FCF/EBITDA), R&D and Capex each as % of Revenue, Net Debt (Total Debt − Cash & Equivalents) and Net Debt / EBITDA.

*Why not divide each segment by the sum of all segments?*
Data Integrity Rule 8 requires consolidated total revenue, as reported on the income statement, as the denominator. The skill explains that the sum of segments often exceeds consolidated revenue because of intersegment eliminations. Dividing by the consolidated figure keeps the percentages in line with the total revenue printed elsewhere in the tear sheet.

*What happens when segments don't add up to total revenue?*
Claude is told to verify that they sum within rounding tolerance. If they do not, the total row is omitted, since the skill prefers that to publishing inconsistent math.

*Is the percentage column checked too?*
Yes. Any "% of Total" column is verified to sum to about 100%.

*Does revenue feed a similar check outside the segment table?*
It does in valuation. When the tear sheet shows both EV (enterprise value) and EV/Revenue, Claude confirms that EV / Revenue approximately equals the stated multiple.